Translating a travel phrasebook app's strings is easy to split up. Repeating the check until every locale is clean, then collapsing the results into one list, is where Joon-ho's helper agents get stuck, so he reruns batches by hand.

He started from Anthropic's orchestration mode example, a Python script for the Claude API using `claude-opus-5-6`. Its Workflow tool accepts only a flat list of subtask strings and runs them as parallel subagents, which leaves no place for control flow.

A production harness typically adds sandboxed orchestration scripts. The model emits a short orchestration program containing branching, loops and reduce steps, and the harness runs that program inside an isolated interpreter. For Joon-ho, a loop could repeat the locale check, a branch could skip clean locales, and a reduce step could merge the findings. The small example does not include the interpreter, so he adds it to his harness.